**How do I end zero data retention for a single end customer?**

*One customer is moving off our ZDR offering. Should I always delete the eligibility mark from their user profile as part of that?*

Not always. On Claude Platform, you end zero data retention (ZDR) for an end customer by no longer sending their requests with ZDR. That's the step that takes effect. The mark, which is the `efs_edc_20261119` key in the user profile's `policy_attestations`, is a separate matter. Remove it only when the customer doesn't also have Enterprise Frontier Safeguards through you; if they do, leave it in place. When removal is appropriate, do it after you've stopped their ZDR traffic.